Returning from a meeting, a platform engineer named Adaeze found that the Claude Code session she had left in auto mode had been refused an action along the way. She wanted to see what was denied, and then look at the rules behind such decisions.

Both jobs live in the dialog that the Claude Code command `/permissions` (alias `/allowed-tools`) opens. There she can review recent auto mode denials. The same dialog has an **Auto mode** tab, where she can view the auto mode classifier rules and edit them.

```
/permissions
```

Adaeze reads the recent denials first, then switches to the **Auto mode** tab to adjust the classifier rules. For anyone working in the Claude Code desktop app, the way to make changes is to edit the settings files instead of using the dialog.